A public library's systems developer tries to reset the reference desk's Slack workspace by applying an empty settings object. The run ends in an error, and he needs to know whether the workspace is now half cleared.

It is intact. The workspace stores a restricted runner pool, whose `ccpool_` ID lives in `environment_id`, and `settings = {}` would have cleared that ID. Any Claude Tag Terraform apply that would change or clear the ID fails with `runner_pool_restricted`, and not one of that resource's changes gets stored. A resource's first apply fails the same way when it would alter or clear the ID, and channels follow the same rule.

Read the ID from the data source's `settings.environment_id`, set `environment_id` to it, and apply again. The Claude Tag API is a Claude Enterprise-only beta.